**Disconnect in the Claude app's Home tab**

**Disconnect**, in the Claude app's **Home** tab in Slack, removes the link between a member's Slack and Claude accounts and revokes the tokens Claude Tag held for them. It doesn't delete the member's earlier direct-message conversations and notes, or the channel work they started; those go with the workspace. Claude keeps responding in channels. One-to-one direct messages and personal connectors stop working for that member until they reconnect.